**Which Claude-based tools did Benchling actually ship?**

Three AI assistants, according to Anthropic's case study on the biotech R&D platform: Data Entry Assistant, Notebook Check and SQL Assistant. Benchling aimed each one at a particular pain point in scientific research. Data Entry Assistant converts unstructured study reports or instrument files into structured records. Notebook Check performs the first review of scientific documentation. SQL Assistant produces database queries and dashboards from plain English. All three are powered by Claude, which Benchling uses in Amazon Bedrock.